An instructional technology specialist keeps a spreadsheet of the add-ons that staff at his college have asked about, with a column for what each one exposes to the assistant. A math lecturer has requested the one that supplies questions from Eedi, and he needs to fill in that column accurately. The Eedi plugin's page in the Claude marketplace lists two tools:

```
search_questions
get_questions
```

He enters both names exactly as written, in lowercase with an underscore. For the purpose column he can draw on the same listing, which says the plugin gives access to Eedi's math questions and lets users find ones aligned to their topics and standards, build sets of quizzes, and reveal student strengths and misconceptions.